# Self-test: Agent Skills on the Claude API

Agent Skills are folders of instructions, scripts and resources, named in a Messages request's `container` and managed through the Skills API. "Beta header" below means `skills-2025-10-02`.

**1. Code refers to `CreateSkillResponse` and `GetSkillResponse`. What replaces them once the beta header is gone?**
The per-operation types give way to `Skill`, `SkillVersion`, `DeletedSkill` and `DeletedSkillVersion`.

**2. A Skill has three versions and a client deletes the Skill. What is the result?**
With the beta header, a 400 error, because versions still exist. Without it, the Skill and all three versions are deleted.

**3. A Skill has one version and a client deletes that version. What is the result?**
The beta header permits it and leaves a versionless Skill. Without the header the call returns a 400 error, and the options are uploading a replacement version first or deleting the Skill.

**4. An upload has `SKILL.md` at its root. Is that valid?**
Yes, without the beta header. With it, files belong in a top-level directory matching the Skill `name`. Stored paths are identical in both cases.

**5. Where does the `version` in `{"type": "custom", "skill_id": "skill_01AbCdEfGhIjKlMnOpQrStUv", "version": "skver_01AbCdEfGhIjKlMnOpQrStUv"}` come from?**
From the create-version response or the List Skill Versions API. It is a string, quoted in JSON and YAML even if it appears numeric.

**6. With prompt caching in use, a request sends `container={"skills": [{"type": "anthropic", "skill_id": "xlsx", "version": "latest"}]}` and `tools=[{"type": "code_execution_20250825", "name": "code_execution"}]`. The next appends `{"type": "anthropic", "skill_id": "pptx", "version": "latest"}`. Hit or miss?**
A miss, because the added Skill changes the prefix.